Where should a Claude agent be told that time matters? Either place works as a location for the message: the first `user` message, or the system prompt instead. That statement is one half of the technique for faster, cheaper agents, and the other half is an elapsed-time reading sent with each request. The pair can cost some score, so verify it on your tasks. Developers who want to see both halves implemented for several agents working together can start from the Claude Cookbook recipe titled "Multi-agent teams under latency pressure and budgets".